**Making the RAG chatbot act as a venture capital analyst**

The chatbot in the Claude Cookbook's MongoDB RAG tutorial (Python, March 2024) is prompted to take the part of a Venture Capital Tech Analyst. Its instructions say that it has access to tech company articles and information, and that advice should draw on what it is given. That role text is kept apart from the user message, which carries the query and retrieved context. In the request to `claude-opus-5-5`, it is the `system` argument of `client.messages.create`:

```python
system="You are Venture Captital Tech Analyst with access to some tech company articles and information. You use the information you are given to provide advice.",
```